Requests from a car-rental company's backend pass through an outbound proxy that allows only listed method-and-path pairs. To let the deployment service manage its AI assistants, an engineer guesses at the usual REST pattern and lists `PUT`, `PATCH` and `DELETE`. Updates never get through.

The Claude Managed Agents API offers five operations on agents, the stored configurations that sessions start from:

| Operation | Method | Path |
|---|---|---|
| Create | `POST` | `/v1/agents` |
| List | `GET` | `/v1/agents` |
| Get | `GET` | `/v1/agents/{id}` |
| Update | `POST` | `/v1/agents/{id}` |
| Archive | `POST` | `/v1/agents/{id}/archive` |

All three write operations use `POST`, update included, so the proxy needs only `GET` and `POST` rules for these paths. Agents have no delete operation. The archive path deserves thought before it is allowed: archiving is permanent, and new sessions cannot reference an archived agent.